**The Tiller plugin for Claude is read-only, right? Just lookups on transactions?**

Not judging by its tool list. The Tiller plugin in the Claude marketplace, which gives Claude access to the transactions in your Tiller spreadsheet, lists four tools, and one of them is `update_transactions`. The complete set is:

- `list_categories`
- `list_spreadsheets`
- `query_transactions`
- `update_transactions`

Two of the four names begin with "list", one for categories and one for spreadsheets. The other two concern transactions: `query_transactions` is named for querying them, while `update_transactions` is named for updating them. The marketplace listing for Tiller gives the tool names only, and it describes the plugin's purpose as letting you ask Claude questions about your spending.